Nothing can be uploaded into a plugin marketplace that is synchronized from a Git repository; its Plugins arrive from the repository its owner connected. Uploads are how the other kind of marketplace gets its Plugins. In the Claude Enterprise Plugins API, the `source` field returned by List Plugin Marketplaces distinguishes the two: `github`, `gitlab` or `public_git` marks a repository-synchronized marketplace, and `manual` marks one filled by uploads.